**Code review: sandbox paths in a Claude Code project settings file**

A teammate proposed these `sandbox.filesystem` lists for `.claude/settings.json`. The lists control what Claude Code's sandboxed commands can read and write, and the team works on both macOS and Linux.

```json
{
  "sandbox": {
    "filesystem": {
      "denyRead": ["/**/*.pem", "~/data/{keys,tokens}"],
      "allowRead": ["./app/[slug]"],
      "allowWrite": ["/usr/local/bin"]
    }
  }
}
```

**`/**/*.pem`: change.** On Linux and WSL2 this `denyRead` entry blocks no reads at all, because the wildcard appears before any directory name. Our `.pem` files are under `/srv`, so use `/srv/**/*.pem`. If other top-level directories hold them, each gets an entry of its own.

**`~/data/{keys,tokens}`: change.** Claude Code reads braces, like parentheses, as ordinary characters. This entry names a single directory called `{keys,tokens}` and does not expand into alternatives. Replace it with `~/data/keys` and `~/data/tokens`.

**`./app/[slug]`: check first.** In `allowRead`, the brackets also act as a pattern on macOS, Linux, and WSL2, so sandboxed commands can reach one-character names taken from `slug`, for example `app/s` and `app/g`. Rename any such path they shouldn't reach. The pattern reading holds for every list on macOS, including `allowWrite`, and for `denyRead` and `allowRead` on Linux and WSL2.

**`/usr/local/bin`: remove.** `allowWrite` is for a subprocess such as `kubectl` or a build tool that must write beyond the working directory, the per-user temp directory, and directories added with `--add-dir`, `/add-dir`, or `permissions.additionalDirectories`. This directory is on our `$PATH`. Code written to `$PATH` directories, system configuration, or shell startup files can run outside the sandbox later, so avoid all three.